**Is Claude Mythos 5.1 text-only? And when people say "1M model", is that how much it can write?**

Neither is quite right. Claude Mythos 5.1 accepts both text and images as input, and it produces text as output.

The 1M figure is the context window, which holds 1M tokens. The length of a response has its own, smaller limit: up to 128K output tokens on the synchronous Messages API.

Its training data cutoff and its reliable knowledge cutoff are both June 2026. The reliable knowledge cutoff is the date through which the model's knowledge is most extensive and reliable. Access to Claude Mythos 5.1 is limited to organizations verified through Anthropic's verification programs.